A data engineer is designing a warehouse table for daily artifact statistics and needs to know which columns to create before the first load.

Get Artifact Activity, the beta Claude API endpoint `GET /v1/organizations/analytics/artifacts`, responds with two top-level fields. `data` is an array of `BetaAnalyticsArtifactActivity` rows. `next_page` is a string or null: a cursor for grouped queries, and always null for ungrouped ones. The example 200 response, which uses placeholder values, shows nine fields in a row:

```json
{
  "data": [
    {
      "artifact_type": "artifact_type",
      "artifacts_created_count": 0,
      "distinct_user_count": 0,
      "is_shared": true,
      "published_artifacts_created_count": 0,
      "product": "product",
      "rbac_group_id": "rbac_group_id",
      "rbac_group_name": "rbac_group_name",
      "user_id": "user_id"
    }
  ],
  "next_page": "next_page"
}
```

She can map each of those fields to a column. The example row has no date field, so she should add a column for the `date` that she requested.